**Runbook: look before you delete with the Claude Platform Skills API**

Use this procedure when someone asks you to remove skill content through the Skills API. In the paths below, `{id}` stands for a skill ID such as `skill_abc123`, and `{version}` identifies one version of that skill. Each delete path has a matching read at the identical path, so the target can be retrieved before it is removed.

**Step 1: settle the scope.** Ask whether the request concerns a single version or the skill itself. Delete Version and Delete Skill are separate operations, and the answer decides which track to follow.

**Track A: one version**

1. Retrieve it with Get Version, `GET /v1/skills/{id}/versions/{version}`, and confirm that it is the version the requester means.
2. Keep the path unchanged and switch the method. `DELETE /v1/skills/{id}/versions/{version}` is Delete Version, which removes that one version.

**Track B: the skill**

1. Retrieve it with Get Skill, `GET /v1/skills/{id}`, which returns a single skill, and confirm the match.
2. Send Delete Skill to the same path: `DELETE /v1/skills/{id}`.

**Step 2: reread the path before sending any `DELETE`.** A path that stops at the skill ID addresses the skill. A path that continues through `/versions/` to a version addresses only that version.

For a request to retire the skill `skill_abc123`, Track B produces this pair:

```
GET    /v1/skills/skill_abc123
DELETE /v1/skills/skill_abc123
```